**Header, body, or both: which is the tighter setting for my agent's API key?**

*Our Claude Managed Agents setup calls a third-party API using a vault environment variable credential. I'd like the secret exposed in as few places as I can manage. What would you pick?*

Header only is the narrower option. In Managed Agents (beta), the credential's `injection_location` chooses where the placeholder is replaced by the real secret, and creating it with `{"header": true}` limits that to request header values.

The reason lies in how requests get built. Payloads are often put together from content the agent is working with, which makes the body the wider exposure surface. Most services take their API key from a header, so header-only substitution fits them. A client that sends its secret in the body does need `body` enabled.